To find a given part of a protocol before final assembly, the section number points to the file. Sections 9-12 are written in Step 4 and sit in `waypoints/04_protocol_operations.md`; Sections 7-8, from Step 3, are in `waypoints/03_protocol_intervention.md`; and Sections 1-6, from Step 2, are in `waypoints/02_protocol_foundation.md`. This three-file split of the 12 sections is how the clinical-trial-protocol skill, part of the healthcare plugin in Anthropic's anthropics/healthcare GitHub repository, organizes its work.